One morning Amara, a site reliability engineer at an education startup, finds that the API no longer accepts one of the beta values listed on a workspace in her Terraform configuration. She wants to fix the list without replacing the workspace.

On the `anthropic_beta_workspace` resource of the Anthropic Terraform provider (public beta), that list is the `betas` argument. Its values are sent in the `anthropic-beta` header, in addition to the provider's own `betas`:

```terraform
betas = ["efs-2026-10-01"]
```

Changing only this list updates the resource in place, so editing it does not replace the workspace. When the API stops accepting a value, the fix is to correct the list and then run:

```
terraform apply -refresh=false
```

Amara corrects the rejected value and applies with that flag.